**The same key set in several Claude Code settings files**

If `model` is set in both `~/.claude/settings.json` and the project's `.claude/settings.json`, Claude Code takes the project's value, and a value in `.claude/settings.local.json` beats both. The `--settings` flag and managed settings outrank all three files. This winner-takes-it handling covers most single-value keys. A list like `permissions.allow` behaves differently, as do most lists: entries from the files are merged. The ordering is called settings precedence.